**Q: Total beginner here, working on my own machine. Should I paste my Claude API key into the top of my Python script?**

Don't hardcode it. For local development with the Anthropic Python SDK, the preferred approach is to create the client with no arguments:

```python
import anthropic

client = anthropic.Anthropic()
```

Called this way, the client finds credentials in your environment: the `ANTHROPIC_API_KEY` variable, the `ANTHROPIC_AUTH_TOKEN` variable, or a profile from `ant auth login`. The SDK does have an `api_key` argument:

```python
client = anthropic.Anthropic(api_key="your-api-key")
```

That form is only for cases where you must inject a specific key into the client. An ordinary script on your own machine should use the no-argument form.